A language-tutoring startup is adding a second deployment location. Its developer plans to write a script that tries each Claude model name there in turn and records which ones answer, because he isn't sure the lineup matches the first location.

His doubt is well founded: Claude Models on Google Cloud (Google managed), which Google operates as part of Agent Platform, offers different Claude models in different regions. The probing script is unnecessary, though, because Google publishes the answer in two places. He can open Model Garden at https://cloud.google.com/model-garden and search "Claude", or he can read Google Cloud's "Anthropic Claude models on Agent Platform" page at https://docs.cloud.google.com/gemini-enterprise-agent-platform/models/partner-models/claude.

One general rule narrows his search. Regional endpoints, which send requests only to a named region such as `"europe-west1"`, serve Claude Sonnet 4.6 and earlier models only. Newer models need a global or multi-region endpoint.